# Review comments on a team's draft guide to Claude Code caching

The draft advises teammates on keeping the prompt cache, the API's reusable copy of the unchanged start of each Claude Code request. Five lines need correction.

> "Any permission mode change is free."

Too broad. Switching between Manual and accept edits keeps the cache. With the `opusplan` model setting, however, entering or leaving plan mode can be a model switch, which means an uncached turn.

> "Avoid skills mid-task because they rewrite the prompt."

Skills and commands rewrite nothing. Their instructions are injected as user messages where you invoke them, and earlier conversation content is unchanged. Keep one caveat: a skill or command whose `model` value applies can switch the model for that turn.

> "Saving CLAUDE.md updates Claude immediately and wipes the cache."

Both halves are wrong for the project-root and user-level files. Claude Code reads them at session start and holds them in memory, so a mid-session edit leaves the cached prefix intact. Reloading them takes `/clear`, `/compact`, or a restart of Claude Code.

> "Auto-update can swap versions while you work."

It cannot. New versions download in the background and are applied on the next launch, never mid-session. Teammates who want control over upgrade timing can set `DISABLE_AUTOUPDATER=1`.

> "Upgrades have no effect on caching."

They usually do. A new version typically changes the system prompt or tool definitions, which sit at the front of every request. The first conversation started after the upgrade therefore builds its cache from the top, and users experience this as an uncached first turn following the restart.